Compare one value on the server certificate with one value on the certificate authority (CA) certificate when you issue the server certificate for an MCP tunnel in Claude Enterprise. The two values must match, and a missing extension on either side breaks a requirement. On the CA side, the extension to read is `SubjectKeyIdentifier`. On the server side, its counterpart is `AuthorityKeyIdentifier`.